A `claude-lock.json` update that never gets to the default branch breaks the following CI run of `ant apply`, the `ant` CLI command that manages Claude API resources from files. The lockfile holds the ID of each resource a file created, and the consequence of losing it depends on what the earlier run did. If it only created resources, the next run creates them a second time, and that includes scheduled deployments. If the earlier run also updated an existing resource, the next run refuses to apply.